**The migration check for sandboxes on `v1beta1`**

The migration check confirms that self-hosted Claude Managed Agents works on GKE after its sandboxes move to the Agent Sandbox `v1beta1` API. Have a new session run a command, and have an older session do the same. If either fails, look here:

```bash
kubectl -n cma logs deployment/cma-dispatcher
```

A maintenance exclusion stays until both sessions succeed and neither of the migration's version checks shows `v1alpha1`. When a Managed Agents upgrade is still in progress, finish starting the new release before checking, and run that upgrade's `helm upgrade` for each sandbox chart that was neither switched nor reinstalled.